**A faster start that defeats configuration evals**

When a CI suite runs Claude Code with `claude -p` for each of many evals (prompts graded by checks), a quicker startup is tempting. Claude Code offers one for non-interactive runs, and it works by skipping three things: CLAUDE.md, skills, and hooks. A suite built to test agent configuration is testing exactly those files, so the option must be left off there. The flag in question is `--bare`.